**Q: Why don't Anthropic's cookbooks explain the theory or list every parameter?**

Both omissions are deliberate, according to the cookbook-audit skill in the anthropics/claude-cookbooks repository, which holds the guidelines for reviewing cookbook notebooks. The skill says cookbooks are not comprehensive explanations and gives two examples of what they leave out: transformer architecture and probability theory. Its reasoning is about the reader. People follow cookbooks to solve problems they face today. They are busy, in the midst of learning or building, and want to use what they learn for their immediate needs. The skill also says cookbooks are not reference docs. They don't exhaustively document every parameter, and they link to the appropriate resources in Anthropic's documentation as needed.